**Q: Our team keeps its documents in Everlaw. Is there a way to look through that material from inside Claude?**

Yes. Everlaw has a listing in the Claude marketplace on claude.com, at https://claude.com/marketplace/plugins/everlaw. The listing describes the integration in one line: "Search and explore your Everlaw database in Claude." What gets searched is your own Everlaw database, and Claude is where you do the searching and exploring. The listing page carries an "Add to Claude" link, which opens in a new tab.